Every prompt you give Claude Code, and the files that Claude reads during the session, go to the Anthropic API or to the provider you have configured. Running the session in a sandbox leaves that transmission as it is. If your aim is to reduce what the model receives, isolation is not the control for it, because Claude Code's sandboxing approaches govern file changes and network reach instead.